SlickTrip, a travel plugin in the Claude marketplace, includes these tools for flights and seats: `search_flights`, `search_return_flights`, `track_flight`, `price_calendar`, `add_flight_bucket_list`, `flight_lookup`, `route_airlines`, `seat_availability`, `track_seats` and `booking_options`. They sit alongside the plugin's hotel tools and watch tools. SlickTrip's listed flight features include live-price search, a calendar of a route's cheapest days, open-seat lookup and price alerts.